Two HTTP clients live side by side in a library cataloging tool: the Anthropic one for messages, and a second general-purpose one that the developer added to reach a single Claude API endpoint for which the crate offers no method.

The second client can go. The client in the Anthropic Rust SDK (in beta) has `get()`, `post()` and the other HTTP methods for calling endpoints that have no dedicated method. Pass the path, attach a body with `json_body()` when the call needs one, and await the result:

```rust
let body = json!({ "name": "my-widget" });
let widget: Value = client.post("/v1/widgets").json_body(&body).await?;
```

The path `/v1/widgets` and the body are examples to replace with the endpoint's real path and fields. The annotation on `widget` reads the response as a JSON `Value`.